A Claude Tag channel rule's environment has to stay available after an Owner selects it. Should that self-hosted environment later be deleted, or limited so that only some members can use it, the Slack channels relying on it can no longer start new sessions. A warning then appears on the rule's page, which you open from the **Channels** tab. The fix is made in the rule's **Environment** field, by selecting a different environment or selecting **Inherit**.